A school's IT helper wants to add Claude-written quiz questions to a small grading tool. The tool runs on an old classroom server with Python 3.9, and she needs to know what to install and whether that interpreter will do.

The package she needs is the Anthropic Python SDK, the library that Python programs use to call the Claude API. Its name on pip is `anthropic`:

```bash
pip install anthropic
```

The interpreter has to change first. The Anthropic Python SDK requires Python 3.10 or later, so 3.9 falls below the minimum. She moves the grading tool to Python 3.10 or a newer release, runs the install command in that environment, and can then write `from anthropic import Anthropic` in her code.